A structural biologist asks an AI for next steps on her project and receives textbook suggestions she ruled out a year ago. She now keeps a text file of background and pastes it into every new conversation.

AI Fluency for Scientists, a beta course on Claude Academy, treats this in the part titled "Give AI the context and goals it needs." The course explains that AIs tend to give generic answers unless they have context about your work. It shows what an AI needs to know in order to be helpful, and how to make that context persist between sessions, which is the job her text file was doing by hand. By the end of this part she will have an AI that already knows her research, methods and goals, plus five experiments to try with it.